`userProfileId` in Java, `userProfileID` in PHP and `UserProfileID` in C# and Go are the SDK spellings of `user_profile_id`, a field of the create-workspace request in the Claude Platform Admin API. Its value is the customer's user profile ID, and setting it links an Enterprise Frontier Safeguards (EFS) workspace to that customer. You can neither change nor remove the link. Reusing the workspace and its user profile for a different customer sends the newcomer's safety data to the first customer's bucket and key, so never do it.